A pause on a self-hosted Claude Managed Agents server ends sandboxes. It ends those belonging to the paused agent's sessions, including idle sessions, and those of coordinators' sessions in which the agent is running a command. Unpausing the agent afterward doesn't restore what was lost: the sandboxes' processes, their logs, and any files outside a `/workspace` volume don't come back.